Claude in Chrome, the extension that lets Claude read and navigate web pages such as Gmail, can give deeper prep for important calls. Ask it to summarize your recent correspondence with the meeting's contacts, and it surfaces what has been discussed and what might come up. A follow-up prompt could be: "For the Acme meeting, can you summarize the last few email threads I've had with them?"